# Post-Incident Review: A Claude Agent That Reported a Web Fetch as Lost

**Setup.** A support agent on the Claude Messages API ran `claude-opus-5-6` with two tools in the request's `tools`. One was the `web_fetch` tool, which reads content at a specific URL. The other was a client tool, meaning a tool that the application executes itself, used for looking up orders.

**What happened.** A customer pasted a link to a returns policy and asked whether an order qualified. Claude issued the fetch and the order lookup in one group of parallel tool calls. The response arrived with `stop_reason: "tool_use"` and no fetched content, so the monitoring code logged a failed fetch and aborted the turn.

**Cause.** The monitoring code assumed that every fetch call arrives together with its result. That normally holds, because web fetch is a server tool: the API retrieves the content during the request and inserts it into the conversation, and the application neither runs anything nor returns a `tool_result` for it. A group that mixes web fetch with a client tool is the exception. There the API responds before the fetch has run, and it carries out the fetch when the client `tool_result` blocks are sent back.

**Why tests missed it.** The application doesn't schedule fetches. Claude determines when to fetch from the prompt and the URLs available, then analyzes the content and answers with optional citations. None of the test prompts had produced a mixed group.

**Fix.** On `stop_reason: "tool_use"`, the agent now runs the order lookup, returns a `tool_result` for that client tool only, and reads the fetched policy after the API has run the fetch.